**Latency is hurting us. After some action sequences Claude needs a whole extra API call just to look at the page. Any trick?**

Attach the observation yourself. With the browser use tool (`browser_toolset_20260801`), your application can add a fresh screenshot or accessibility tree as an extra content block on the last result of the batch, which saves a round trip. There is one exception. A tab-management result (`new_tab`, `switch_tab`, `close_tab`, `list_tabs`) must be exactly one `browser_state` block, so put the extra block on the last result that isn't one of those calls.

Don't overcorrect by returning an image for every call, as that isn't needed. Supported models such as `claude-opus-5-5` typically close a batch with their own observation call: `screenshot`, `read_page`, or `get_page_text`.